**Q: I'm new to the TRES Finance plugin for Claude Code. If all I have is a transaction hash and not a block explorer link, I can still get that transaction into my TRES ledger, correct?**

Correct. The plugin's `tres-explorer-tx-to-ledger` skill accepts either input: an explorer URL or a transaction hash. Its purpose is to add a blockchain explorer transaction to the TRES Finance ledger. Once you provide the URL or the hash, the skill parses the on-chain data for that transaction into a structured ledger entry. A hash on its own is therefore enough, and an explorer link works as well when that is what you have.